A shared spreadsheet titled "who stopped what" is how a coffee roaster's small tech team tracks its suspended agent jobs. It is usually out of date, and nobody can say whether the green-bean inventory job was halted on purpose.

Claude Managed Agents (beta header `managed-agents-2026-04-01`) already records the distinction. Each job is a scheduled deployment, an agent run on a cron schedule, and a paused one carries a `paused_reason`.

After a call to `client.beta.deployments.pause(id)`, the field reads:

```json
"paused_reason": {"type": "manual"}
```

After an unrecoverable session-creation error, such as an archived environment or vault, `paused_reason.error.type` mirrors the `error.type` of the failed run, for example `environment_archived_error` or `vault_archived_error`.

A manual pause needs only `client.beta.deployments.unpause(id)`, which clears the field. An error pause calls for fixing the referenced resource, or pointing the deployment at another one, before unpausing.